**Does the "Back to Individual Contributor (IC)" guest lecture get into senior engineers using AI agents in place of growing a team?**

Yes. According to its claude.com listing, the lecture covers how AI agents let a senior individual contributor (IC), an engineer who manages no team, "scale their judgment through agents instead of headcount". Headcount here means the number of people on a team. The session is also to cover how this changes the dynamic between ICs and managers. It was scheduled for December 17, 2026, with Ryan Law of Grab as speaker, and the listing notes that his views are his own and don't represent Anthropic.